The agentic go-to-market capability that Cox Communications and Accenture were building was still in pilot as of Anthropic's June 29, 2026 case study, which called it the most ambitious of Cox's systems. It runs from a prospect's first signal all the way to contract close. Along the way it generates and places ads through Amazon Ads, builds a tailored landing page for each prospect, and moves the opportunity forward on its own.